Workers for a construction-estimating agent share one network filesystem, and the deployment script force-kills them on every release. An engineer finds project notes from last week's sessions still sitting under `/mnt/memory/`.

Those are leftover working copies of memory stores. In self-hosted sandboxes on Claude Managed Agents (beta), Anthropic hosts the store, while the worker holds a local copy at that path during a session and deletes it when finished. A worker that exits without running its teardown skips the deletion, and the copy stays behind.

Three jobs fall to the engineer's team rather than to Anthropic: removing leftover copies, setting the permissions on `/mnt/memory/`, and keeping sessions isolated from each other when they share a filesystem. Letting workers reach their teardown during releases avoids creating leftovers in the first place.